**Q: Can admins block bypass permissions mode and Auto mode in Claude Code?**

Yes, and each mode has its own setting. Open the Enterprise Admin Console, go to **Organization settings > Desktop 3P**, and use the **Capabilities** page.

- **Disable bypass permissions mode** makes Claude Code in the terminal refuse bypass permissions mode.
- **Allow Auto mode** controls Auto mode. When it's off, developers can't use Auto mode.

The two settings are phrased in opposite directions. To block both modes, turn **Disable bypass permissions mode** on and turn **Allow Auto mode** off.